Setup is finished at a parking-management software company, and two people are waiting. A developer wants to try a few sample prompts, and the product owner wants to route live operator traffic to the new Claude Platform workspace.

Each has a different gate, because the workspace uses Enterprise Frontier Safeguards (EFS). The developer's test requests wait until Anthropic approves the company's first user profile. There are two ways to get that approval: onboard the first customer, or use one user profile for the whole application. The Claude Console can request approval of a whole-application profile.

The product owner's real traffic waits until the team confirms that the bucket change took effect. Before then, Sealed Safety Data might go to Anthropic-managed storage instead of the company's bucket. The launch plan lists both as separate items.